**Why did details from Claude's reasoning vanish after I customized the compaction prompt?**

*On Claude Opus 5.5, I set my own summarization text. Facts that appeared only in earlier thinking blocks no longer survive compaction.*

That is expected. In the Claude Messages API's threshold compaction beta (header `compact-2026-01-12`), which summarizes older context, setting custom `instructions` on the `compact_20260112` edit makes these models summarize from the visible conversation alone:

- Claude Fable 5.2 and Claude Fable 5.1
- Claude Mythos 5.2 and Claude Mythos 5.1
- Claude Opus 5.6 and Claude Opus 5.5
- Claude Sonnet 5.6 and Claude Sonnet 5.5
- Claude Haiku 5.5

On any of them, something that exists only in an earlier thinking block won't reach a summary written under a custom prompt. When the summary needs those details, remove `instructions` and keep the default prompt.